**Error codes of the beta Connectors API**

The beta Connectors API on the Claude Platform defines four error codes, and all four come with HTTP status 400. Each has its own details object, which carries the matching `error_code`:

- `connector_previously_removed` uses `BetaConnectorPreviouslyRemovedErrorDetails`.
- `connector_requires_setup` uses `BetaConnectorRequiresSetupErrorDetails`.
- `connector_unavailable` uses `BetaConnectorUnavailableErrorDetails`.
- `too_many_connectors` uses `BetaTooManyConnectorsErrorDetails`.

For example, a `BetaConnectorUnavailableErrorDetails` object has this shape:

```json
{"error_code": "connector_unavailable"}
```